An open-source maintainer built a bot on Claude Sonnet 5 that sorts new bug reports in one running conversation. Every request resends the instructions and all earlier turns, and the bot pays full input price for that same text each time.

Prompt caching on the Claude API fits this. It stores the repeated start of a prompt so later requests read it at the cache-read price, and it cuts spend without touching quality.

Anthropic ran a 20-issue triage job on Claude Sonnet 5 with caching off and with caching on, three runs each, with `max_tokens` at 700. A session averaged $3.36 USD with caching off and $0.57 USD with it on, a saving of 83%. The maintainer should turn caching on before trading away quality with a cheaper model, then check the cost using the `usage` fields of each response.